**Surely older agents get an exemption? Ours were pinned long before the workspace allowlist was tightened.**

Age earns no exemption. Claude Managed Agents never grandfathers an existing `inference_geo` pin, the `model` setting that fixes which geography serves an agent's model requests. When the workspace's `allowed_inference_geos` allowlist narrows and no longer includes the pinned value, it doesn't matter that the pin was valid when it was saved. The reason is that workspaces rely on these pins for compliance.

In practice, the pin is validated when the agent is saved, when a session is created and on every turn. After the allowlist drops the value, new sessions can't be created from that agent, and sessions that are already running refuse further turns.